**Q: I've been hunting for a request parameter that disables the screenshot injection check in computer use. What am I missing?**

The route is Anthropic support: to opt out and turn off the prompt injection classifiers for Claude's computer use tool, contact support at https://support.claude.com/en/. These classifiers scan the tool's results, screenshots included, and when they spot a potential injection they steer the model to check whether the instruction really came from you before acting on it. That protection isn't ideal for every use case, and a workflow without a human in the loop is one example. Before opting out, remember that Claude can in some circumstances follow commands found on webpages or in images, so isolating it from sensitive data and actions matters.